After an afternoon of prototyping a shopping assistant on Claude Managed Agents (public beta), Elena wants to leave nothing lying around. The Claude Cookbook memory guide of April 24, 2026 used this order in Python: wait for each session to go idle, then archive the sessions, delete the memory store (the agent's persistent files), and archive the agent and environment.

```python
from utilities import wait_for_idle_status

wait_for_idle_status(client, session.id)
client.beta.sessions.archive(session.id)
client.beta.memory_stores.delete(store.id)
client.beta.agents.archive(agent.id)
client.beta.environments.archive(environment.id)
```

`wait_for_idle_status` came from a `utilities` module that the notebook imported separately from `anthropic`. With several sessions, Elena waits on and archives each one. The verbs differ: sessions, agents and environments are archived, whereas memory stores are deleted. A shared store called `catalog` also needs `client.beta.memory_stores.delete(catalog.id)`, and any seeding of a store must happen before its deletion. The API may change before general availability.